# Generated and hand-written code in the Anthropic C# SDK

The GitHub repository anthropics/anthropic-sdk-csharp contains the official C#/.NET SDK for the Claude API. It has two layers. Much of the code is generated from the OpenAPI spec, the machine-readable description of the API. Helpers, adapters, credentials and platform clients are written by hand and layered on top. The repository's contributor guide, CLAUDE.md, draws several working rules from this split.

The first rule is that generated files are safe to edit. New generator output is git-merged with custom changes and does not overwrite them, so a fix belongs wherever the faulty code lives. If a later generation touches the same lines, the result is just a merge conflict.

A local patch may still leave the origin of a bug untouched, so CLAUDE.md says upstream bugs are worth flagging as such even when the patch lands first. There are two upstream suspects. When a real API response cannot be deserialized or validated by the generated types, because of a missing "required" field, an unknown enum member or a nullability mismatch, the evidence points at the OpenAPI spec. When generated infrastructure is broken (retries, SSE parsing, serialization, disposal), it points at the generator, and a fix made there repairs every SDK.

The split also limits what CI can notice. The script `./scripts/detect-breaking-changes` takes the generated `Services` and `Models` tests from `main` and compiles them against the contributor's branch. Only the generated API surface is visible to it. A break in hand-written public API, meaning helpers, adapters, credentials or platform clients, has to be called out by the author of the pull request. Should the job fail in the same way on the base branch without the author's changes, the cause is pre-existing drift awaiting release and not the pull request.